Sign-in to Claude for Outlook that stops with an error on an LLM gateway in the `anthropic` format (`gateway_api_format: anthropic`) can come from a failed request for the gateway's list of models. That failure differs from a response that succeeds but lists no Claude models, which has its own workarounds. An outright failure blocks sign-in, so it takes priority over other fixes. The endpoint for the IT team to repair is `GET /v1/models`.